**Q: When should an agent be evaluated, and what does "hillclimbing" mean?**

Evaluate it before any production launch. Anthropic's article "Don't let infrastructure slow down your agent build" says you gain confidence in an agent by running evals on realistic data, through the same gateway and runtime it will use in production. The gateway is the agent's one governed way to reach systems, and the runtime is what runs the agent at scale.

Evals also give you a set of target outcomes and a bar to build against as you iterate on the agent's specification. That process is known as "hillclimbing."